Credential format is worth checking early when planning to authenticate SPIFFE workloads to the Claude API. The workload has to be able to obtain its identity as a signed JSON Web Token, because that is the only form it can present to Anthropic's token-exchange endpoint. An X.509-SVID cannot be used in its place. The required format is the JWT-SVID, and the rule belongs to Workload Identity Federation (WIF).